**Decision guide: pulling back a faulty plugin during an encryption key outage**

Suppose a plugin owned by your Claude Enterprise organization has a bug, and the organization's customer-managed encryption key happens to be unavailable. The Plugins API offers several ways to deal with a bad plugin, but the outage closes most of them.

**Roll back to an earlier version?** This is not possible now. A rollback changes the served version (the one members receive), and served-version changes return `400` with `cmek_key_disabled` or `cmek_key_network_blocked` until the key returns.

**Upload a fix?** New versions are refused with the same status and codes. Publishing a replacement as a new plugin fails too, since plugin creates are also blocked.

**Delete the plugin?** Do not count on it. For a plugin in the library marketplace, which is created by the organization's first upload, the delete can come back as `400 cmek_key_disabled`. The plugin then stays in place, because removing it requires withdrawing its skills from claude.ai first, and that step depends on the key.

**Change who can use it?** This option remains open. Installation settings determine who can use an organization-owned plugin, and they work normally without the key. A setting applies to the whole organization or to one group:

```
GET    /v1/organizations/plugins/{plugin_id}/installation_settings
POST   /v1/organizations/plugins/{plugin_id}/installation_settings/{target}
DELETE /v1/organizations/plugins/{plugin_id}/installation_settings/{target}
```

Group settings use `rbac_group_` IDs, which you get from the group endpoints of User management.

Changing these settings calls for an Enterprise Admin API key, and the `POST` and `DELETE` endpoints accept the `write:plugins` scope. The organization's primary owner is the person who creates that scoped key, so a team without one needs to ask the primary owner.